**Decision guide: choosing a Claude Code learning resource**

Claude Academy points different readers toward different material on Claude Code, Anthropic's tool for software development with Claude. The right choice depends on the question a person brings.

*The reader is new and wants a structured overview.* Claude Code 101 fits this need. It is the introductory Claude Academy course on the product, and it covers three things: what Claude Code is, how it works, and the core workflows for getting real work done with it. The time commitment is 1.5 hours, spread over 12 lessons and 1 quiz.

*The reader wants Claude to know more about the work at hand.* The relevant topic is context. Claude Code users supply it through CLAUDE.md files and through their prompting habits, and both give Claude the context it needs. The resource titled "Giving Claude context", at code.claude.com, addresses the two together.

*The reader is responsible for other people's use of the tool.* Admins and IT staff who are deploying Claude Code across an organization have their own material. Claude Academy directs them to guides on setup, governance, and rollout.

A person can fall under more than one heading. An IT administrator who has never seen the product, for example, could take the 90-minute Claude Code 101 course to learn how the tool works and then turn to the admin guides for the organization-wide deployment.